**Our automation hit a 409 during Claude Tag channel setup, and the error included a channel ID. Can we save that ID and carry on?**

Don't rely on it. The code `slack_channel_set_up_settings_conflict`, returned with status `409`, means that another change overlapped your setup request. That other change might have removed the Slack channel or replaced it, so the value in `error.details.slack_channel_id` may not identify a current channel.

Your request stored no setting, apart from the reply mode exception, which applies after a `409`. If you still need the channel set up, send the setup request again. This applies to the Claude Tag API, which is in beta and available to Claude Enterprise organizations only.